**Q: B12 Website Generator for Claude: just one tool, correct?**

Correct. The Claude marketplace listing for B12 Website Generator shows a single entry under Tools, and its name is `generate_website`. No other tools appear there. The plugin is powered by B12 and uses AI to generate and design a website and to write its code and copy. To create a site with it, the user supplies a name for the project or business along with a description, such as its goals and structure.